A worker in self-hosted Claude Managed Agents, the program that runs an agent's shell and file tools, is not bound by the server's list of destinations. That list describes the server alone. The worker's reach is set by the network access that you grant to the container, VM, or other sandbox hosting it, and each command that an agent runs through the worker gets exactly that access.